# Design note: an internal tool for restoring Claude API keys

**Purpose.** The tool lets an operator restore a disabled key through the Claude API's Enable API Key endpoint, `POST /v1/organizations/api_keys/{api_key_id}/enable`, and then shows which key was restored.

**Which keys get a restore action.** The endpoint exists for disabled keys. Archived keys and expired keys can't be turned back on, so the tool offers no restore action for them. For a disabled Admin API key it points the operator to the Console, the only place where such a key can be turned back on.

**What the confirmation screen shows.** A successful call returns an `APIKey` object. The layout follows the shapes in Anthropic's example response:

- `id`, which there starts with `apikey_`.
- `key_type`, which there is `"user"`.
- `partial_key_hint`, an abbreviated form of the key, given as `sk-ant-api03-R2D...igAA`. The operator can use it to recognize the key at a glance.
- `created_by`, shaped as `{"id": "user_...", "type": "user"}`.
- `principal`, shaped as `{"type": "user_actor", "user_id": "user_..."}`.
- `scope`, shaped as `{"type": "workspace", "workspace_id": "wrkspc_..."}`.

Because these values come from one example, the screen prints whatever the response contains and doesn't hard-code them.

**When the organization is full.** If the organization has reached its limit of active API keys, the call fails with HTTP 400 and `error.details.error_code` equal to `org_api_key_limit_exceeded`. The tool shows a message naming the organization's limit, so that the operator doesn't mistake the failure for a problem with the chosen key. Any other failure is displayed with its status and response body.